A pull request (PR) at a video streaming company merged even though Claude's review had listed a serious problem on it. Kwame, the platform engineer, had assumed such a finding would stop the merge, and he starts drafting a script to scrape the review's prose for alarming words.

The behavior he saw is by design. Findings from Claude's PR review do not approve or block a PR on their own. Branch protection still requires approval from a code owner, and the tech lead sets that human threshold.

Kwame can still gate merges on findings without scraping text. The review's check run publishes its severity counts as a machine-readable tally, so he reads those counts and builds his gate on them. What earns the Important label, as opposed to Nit, is defined in the tech lead's `REVIEW.md` at the repo root.